The CopilotKit finance assistant quickstart in anthropics/claude-quickstarts provisions its agent for a small blast radius because the chat endpoint has no auth. The environment's container gets no outbound network, which is set with `networking: limited` and an empty `allowed_hosts`. Bash and files still work for calculations. If the agent needs to reach specific APIs, hosts can be added to `allowed_hosts` in `environments/financial-assistant.yaml`.